**How to Review a Journal Entry Before Approving It**

Anthropic's Finance & Accounting plugin includes a skill named `journal-entry-prep`, whose review checklist has twelve items for a reviewer to verify before approval. They are grouped here into five steps.

1. **Test the arithmetic.** Confirm that debits equal credits, so the entry is balanced. Check that the amounts are mathematically accurate and supported by calculations.

2. **Check where the entry lands.** The account codes must exist and suit the transaction, and the department, cost center or project coding must be correct.

3. **Check when the entry lands.** The accounting period must be the correct one and must not be closed. The skill names two separate timing mistakes to watch for. A wrong-period error is an entry posted to an incorrect or already-closed period. A cut-off error is a transaction recorded in the wrong period based on its delivery or service date.

4. **Read the explanation and the support.** The description should be clear, specific and sufficient for audit purposes. Supporting documentation should be complete and referenced, and the treatment should be consistent with prior periods and accounting policies. Any unusual or large amount should be explained and justified.

5. **Confirm the controls.** Auto-reversal should be set appropriately, because accruals should reverse. The amount should fall within the preparer's authority level. Finally, the entry must not repeat an existing one. The skill defines a duplicate as the same transaction recorded twice and says to look for duplicates before posting.

The skill does not provide financial advice, and it calls for qualified financial professionals to review every entry before it is posted.